A product manager at a scheduling software company keeps getting the same complaint from the support lead and the marketing manager: they hear about releases too late to get ready. The stakeholder-update skill in Anthropic's product-management plugin (GitHub repository anthropics/knowledge-work-plugins) says that cross-functional partners such as design, marketing, sales and support want three things: what is coming that affects them, what they need to prepare for, and how to give input. Its partner template answers those needs in four parts:

```
What's coming:
- [Feature/launch] — [Date]. [What this means for your team].

What we need from you:
- [Specific ask] — [Context]. By [date].

Decisions made:
- [Decision] — [How it affects your team].

Open for input:
- [Topic we'd love feedback on] — [How to provide it].
```

Each request carries its context and a date, and each decision is stated with its effect on the partner's team.